**How upstream skills feed a manufacturing quote**

Four Claude for Manufacturing skills hand work to the quoting step. `customer-inquiry-intake` supplies the intake form, and `data-consolidate` supplies the consolidated dataset with its `routings` and `operation_actuals`. Step 7 of `rfq-to-quote` yields the geometry estimate for each line, which the estimator may type in instead. `supplier-quote-request` passes on an awarded bid for an outside process, with its selection record, but only where the quote in question began that sourcing event. The skill that receives all of these is `quote-build`.